Doc comments on Claude API SDK methods list the error codes that apply to each method, giving the class or constant for every code that the method can return. For the complete set of codes across the API, `ErrorDetails` in the API reference is the place to look. Error-code classes might be spread over different namespaces, so a search of the SDK's source code for the class name shows where a given class is defined.